A retail chain's deployment script updates a Slack channel's settings and receives `404`. The developer starts rechecking the channel ID in the URL, but the response carries the code `environment_not_found`:

```text
settings.environment_id: names no environment the organization can use
```

In the Claude Tag API, this `404` concerns the request's environment setting. `settings.environment_id` names no environment or runner pool that the organization can use here, so that setting needs correcting and the ID in the path does not.

A related code, `environment_archived`, has status `400` and the message "settings.environment_id: the environment is archived." It means the setting names an archived environment, and the fix is to name an active one. Both codes belong to the beta Claude Tag API (header `anthropic-beta: experimental-claude-tag-2026-10-21`), available to Claude Enterprise organizations only.